In a growing multi-turn chat with Claude, each new request ideally reads the earlier history from cache and writes only the latest assistant reply and user message. After a first request that writes all its content, the next one reuses the prefix from the system prompt through the second user turn and stores just the two newer turns. Automatic caching produces this pattern: with `cache_control` set at the top level of the Messages API request, the breakpoint moves forward by itself and no marker needs relocating.